**Worked example: trying another model on a multiagent session in Claude Managed Agents**

A team has a coordinator agent in Claude Managed Agents and wants to trial `claude-opus-5-6` for one run. Its roster holds a `{type: "self"}` entry, which yields copies of the coordinator, and a second agent referenced by ID. The team creates the session in Python with the `agent_with_overrides` form:

```python
session = client.beta.sessions.create(
    agent={
        "type": "agent_with_overrides",
        "id": agent.id,
        "model": "claude-opus-5-6",
    },
    environment_id=environment_id,
)
```

**Who gets the new model.** The coordinator and its `{type: "self"}` copies take the override. The agent referenced by ID is unaffected, because such roster agents always use their own as-created configuration.

**What the response shows.** The returned `agent` object reports the overridden configuration. Its `id` and `version` continue to point at the base coordinator, so the team can later tell which agent and version the trial came from.

**What happens to the stored agent.** Nothing changes there. The override lives in this session alone, leaving the agent resource as it was and adding no version.

**A change later in the run.** Midway, the team decides to narrow which sites the web tools may reach. Per-tool web settings like `allowed_domains` and `blocked_domains` can be changed on the existing session by sending `agent.tools` through `sessions.update()`, as can permission policies, and the new lists hold for the rest of the session. If the team prefers to turn web access off, the toolset entry below does so and sets the default permission policy to `auto`:

```python
{
    "type": "agent_toolset_20260401",
    "default_config": {"permission_policy": {"type": "auto"}},
    "configs": [
        {"name": "web_fetch", "enabled": False},
        {"name": "web_search", "enabled": False},
    ],
}
```